**Adding components to a plugin that already has a manifest**

A Claude Code marketplace maintainer can add `commands`, `agents`, `skills`, `outputStyles`, or `themes` to a plugin from its `marketplace.json` entry while the plugin's `plugin.json` remains the authority. Claude Code appends those fields to the manifest. Be careful with `hooks`, which is the exception: matchers on the entry take the place of the manifest's matchers, event by event. This behavior comes from `strict: true`, which an entry has by default when it leaves `strict` unset.